Test reports, documentation and regulatory compliance markings all had to be verified by product partners before an item could go live, and the exchanges this required ran back and forth across multiple channels. Those communication bottlenecks between partners and quality assurance (QA) teams significantly delayed product launches. Anthropic's case study describes this as the situation at the Korean home shopping company Lotte Homeshopping before it adopted Claude. Oh Ju-young of the company put it this way: "The communication between our QA team and partners was delaying our launch timeline."